**Code review: a Python helper that reports Safety Case outcomes**

Under Enterprise Frontier Safeguards (beta), Anthropic writes a Safety Case, a JSON request to investigate a set of messages, to the customer's Case bucket. The team answers with a response file. This Python function, submitted for review, takes the parsed Safety Case file minutes after a response is uploaded:

```python
def outcome(case):
    status = case["status"]
    if status["type"] == "open":
        return "response rejected"
    if status["reason"]["type"] == "responded":
        return "received"
    return "not received"
```

**Comment 1: `open` is read too early.** Anthropic looks at `review-responses/` on a schedule, so an `open` status minutes after upload says nothing about the file. Give it a day before drawing a conclusion.

**Comment 2: fetch the file again.** On reading a valid response, Anthropic rewrites the Safety Case file and sets `status.type` to `closed`. A copy parsed earlier never shows that change.

**Comment 3: `status.reason` can be `null`.** Indexing into it then raises an exception. Treating it as "not received" would also be wrong, because a `null` reason can appear while Anthropic holds the response. On Claude Platform, the Safety Cases API always supplies a reason, so send those cases there.

**Comment 4: keep the `responded` check.** A `status.reason.type` of `responded` confirms receipt.

The revised version:

```python
def outcome(case, hours_since_write):
    status = case["status"]
    if status["type"] == "open":
        if hours_since_write < 24:
            return "waiting"
        return "check the response file"
    reason = status["reason"]
    if reason is None:
        return "read through the Safety Cases API"
    if reason["type"] == "responded":
        return "received"
    return "needs review"
```